"Job failed" is all that a ferry operator's dashboard shows when the recurring timetable-notice agent doesn't start. The on-call developer wants a label that points to the thing to check.

With a scheduled deployment in Claude Managed Agents (beta), which runs an agent on a cron schedule, each trigger attempt writes a `deployment_run` record. A failed attempt carries an `error.type` in place of a `session_id`. Example values include:

- `environment_archived_error`
- `agent_archived_error`
- `vault_not_found_error`
- `session_rate_limited_error`

The first two name an archived environment or agent, the third a missing vault (the store of credentials attached to sessions), and the fourth a rate limit on the session. These four are examples rather than a complete set, so the dashboard needs a fallback that displays any other value. Failed records come from `GET /v1/deployment_runs?deployment_id=...` with `has_error=true`, sent with `anthropic-beta: managed-agents-2026-04-01`.